**Which accounts have a default fast mode rate limit on Opus 5.5**

A default rate limit for fast mode on Claude Opus 5.5 came with the end of that model's fast mode research preview. Anthropic did not reserve it for a single level of API account: three usage tiers each received one. As named in the changelog entry "Fast mode for Claude Opus 5.5 leaves research preview," those tiers are Start, Build, and Scale.